**One lever in my Claude API latency plan is a limit that ends some tasks. Is it graded like the other speed-ups?**

Limits are judged on different evidence. In a measured latency search, where each change is tested alone against your current setup, an ordinary change earns the status "kept" by shortening the wait on the metric you chose. For a limit, the test is whether quality held, read together with how many tasks the limit ended and what the new worst case is. Put those figures behind the one-line reason for its status. For either kind of change, also note whether it costs quality or money, since a kept change that does is classed as a trade.